**`agents.archive`, `agents.create` and `agents.update` in the Managed Agents MCP server**

`agents.archive` is a Claude Managed Agents endpoint that the TypeScript MCP server quickstart (`managed-agents/mcp-server-typescript` in anthropics/claude-quickstarts) deliberately does not expose as a tool. Archiving an agent is permanent, with no undo, and the quickstart's reasoning is that "One bad tool call bricks a prod agent". The server also omits `agents.create` and `agents.update`. Its stated reason for those two is that authoring agents belongs in the `ant` CLI or the Console, not in a chat turn.